# Questions about which Claude Code cloud sessions load which configuration

**Do my repository's hooks run in every cloud session?**
No. Hooks in `.claude/settings.json`, along with its `deny` and `ask` permission rules, apply when the session started with one repository and none has been added since. Claude Tag sessions are excluded, and so are cloud threads in a project, PR Steward sessions and Approvals classifier runs, which load less configuration.

**Do MCP servers follow the same rule?**
Yes, for servers defined in the repo's `.mcp.json`. Claude Code locates that file from the session's working directory, and the single-repository condition and the same list of exceptions hold.

**Does a Claude Tag session get my organization's server-managed settings?**
It doesn't. Other cloud sessions fetch server-managed settings from Anthropic's servers at startup and apply them, with one more exception: a self-hosted runner that uses Amazon Bedrock or Google Cloud's Agent Platform.

**My laptop has settings from MDM. Do they follow me into the cloud?**
Settings deployed to your device, whether through MDM or managed settings files, don't reach the cloud environment.

**Is there a managed settings file that cloud sessions do read?**
In a self-hosted environment, where sessions run on your organization's own runners, they also read the managed settings file in the runner image.

**What does Claude Tag miss altogether from this list?**
Claude Tag sessions appear as an exception three times: for the repo's hooks and `deny` and `ask` rules, for `.mcp.json` servers, and for server-managed settings.